# Onboarding note: the Ruby order assistant and its single output class

Welcome to the team. Our order assistant holds multi-turn conversations with Claude Opus 5.6 through the Claude Ruby SDK, and every reply uses JSON outputs, the structured outputs feature that shapes Claude's response to a schema.

You will not find a JSON schema file in the repository. The shape lives in a Ruby class:

```ruby
class OrderUpdate < Anthropic::BaseModel
  required :order_id, String
  required :reply, String
  required :needs_human, Anthropic::Boolean
end

client = Anthropic::Client.new

message = client.messages.create(
  model: Anthropic::Model::CLAUDE_OPUS_5_6,
  max_tokens: 1024,
  messages: [{ role: "user", content: "Where is order A-204? It is a week late." }],
  output_config: { format: OrderUpdate }
)

update = message.parsed_output
```

From the `Anthropic::BaseModel` subclass, the SDK works out a JSON schema and transforms it. The parsed reply lands on `parsed_output` as a typed Ruby object. Notice how the true-or-false field is declared: its type is `Anthropic::Boolean`.

Two habits follow from how the Claude API treats that format.

First, pass the same class on every turn of a conversation. A change to `output_config.format` invalidates whatever prompt cache that conversation thread has. If one turn used `OrderUpdate` and the next used a different class, the thread would lose its cache at the switch. That is the reason `needs_human` is a field on the shared class and not a separate format for escalations.

Second, expect input token counts a little above what the messages alone suggest. With structured outputs, Claude is automatically given an extra system prompt that explains the output format. The increase is slight, and those tokens cost the same as tokens in any other system prompt.